Volunteers at a food bank keep getting "please reconnect your account" prompts from the shift-reminder agent, because the short-lived token they granted runs out.

The chat service is an MCP server using OAuth 2.0, so an `mcp_oauth` vault credential in Claude Managed Agents (beta) applies. Its `auth` object, passed to `client.beta.vaults.credentials.create` in Python, looks like this:

```python
auth = {
    "type": "mcp_oauth",
    "mcp_server_url": "https://mcp.slack.com/mcp",
    "access_token": "xoxp-...",
    "expires_at": "2099-12-31T23:59:59Z",
    "refresh": {
        "token_endpoint": "https://slack.com/api/oauth.v2.user.access",
        "client_id": "1234567890.0987654321",
        "scope": "channels:read chat:write",
        "refresh_token": "xoxe-1-...",
        "token_endpoint_auth": {
            "type": "client_secret_post",
            "client_secret": "abc123...",
        },
    },
}
```

The top level names the server, the access token and its expiry timestamp. The `refresh` block is optional, and it is the part that solves the problem: when it is supplied, Anthropic refreshes the access token on the developer's behalf when it expires. Its `token_endpoint` can't be changed after creation.